Before her company rolls out a new add-on that connects Claude to Workday, a contracts manager needs to know which legal terms govern its use, so that she can pull the right documents for review.

For the Sana from Workday plugin, the Claude marketplace listing names two agreements. Use is subject to the customer's Workday Universal Main Subscription Agreement, abbreviated UMSA, and to the End-User License Agreement.

The listing calls the first one "your" UMSA, meaning the customer's own subscription agreement with Workday, so that is the document she should locate for her organization. The second is published on Workday's website at https://www.workday.com/en-us/legal/end-user-agreement.html. Both agreements apply to using Sana in Claude to get answers and take action in Workday.